A freelance bookkeeper named Priya has no sales database, no CRM and no email account linked to anything. All she has is a customer export. She wonders whether automated prospecting is closed to her.

The grow-pipeline skill in Anthropic's Small Business plugin is built to run either way. Its full connector path is Apollo (or Clay) plus HubSpot, and a mail connector, either Gmail or Microsoft 365, adds sending.

With none of these connected, Priya uploads her customer CSV and the skill combines it with web research. Out come a ranked prospect list and drafted outreach, which she sends by hand, and the log of who was contacted lives in a spreadsheet. The skill's own wording on this route is "That is a real run."